A longer cache duration (TTL) and keep-alives are the two alternatives to pre-warming the Claude API prompt cache. They cover the same gap that pre-warming does, namely the first request to arrive after a quiet spell. Neither is a free substitute: both are billed, as pre-warming is. Comparing the three means listing each one's cost alongside the seconds it saves.